Code with Claude: Extended San Francisco was an Anthropic event dated May 7, 2026, in San Francisco, CA. It was held just for independent developers and early-stage founders. The program combined three kinds of content: founder stories, builder deep-dives, and laptops-open workshops from Anthropic's Applied AI team.